# Decision guide: `CLAUDE_CODE_PROCESS_WRAPPER` or `CLAUDE_CODE_SHELL_PREFIX`

Claude Code has two environment variables that put a script in front of something it starts. They cover different things and call the script in different ways.

| | `CLAUDE_CODE_PROCESS_WRAPPER` | `CLAUDE_CODE_SHELL_PREFIX` |
|---|---|---|
| What is wrapped | Claude Code's own processes | Shell commands Claude runs on your behalf |
| Examples | The background service, agent view sessions, relaunches after an update | Bash tool calls, hooks, commands that start stdio MCP servers |
| What the script receives | The command as separate argv tokens | One shell-quoted string in `$1` |
| What the script does with it | Passes it to `exec` | Re-evaluates it |

**Choose `CLAUDE_CODE_PROCESS_WRAPPER`** when company policy says that Claude Code's own processes must start through a mandatory launcher, the script that applies a sandbox, network controls or credential injection. It needs Claude Code v2.1.208 or later, and earlier versions ignore it. Windows also ignores it, because the launcher contract depends on `exec`, which Windows doesn't support.

**Choose `CLAUDE_CODE_SHELL_PREFIX`** when the target is the commands Claude runs for the user. If you want to wrap each Bash tool call, each hook, or the command that brings up a stdio MCP server, this is the variable that reaches them.

**Don't point one variable at a script written for the other.** A process launcher ends with `exec "$@"` and expects the command already split into argv tokens. A shell prefix wrapper expects the whole command in a single argument and evaluates it again. Since the inputs differ in shape, a script built for either variable doesn't work for the other one.